# Will an all-night translation job flood the sign-in server?

A furniture retailer translates its catalogue overnight with a Rust job that reaches Claude through a company gateway. The engineer has two worries: thousands of requests might each fetch a new token, or one token might expire halfway through.

The Anthropic Rust SDK (beta) handles both. The async function passed to the client builder's `credentials()` fetches an access token, and the client caches the result. A refresh happens in two cases: before the token expires, or after a 401 response.

Inside that function, with `token` as the response from the `oauth2` crate, the lifetime is attached only when the response states one:

```rust
let access_token = AccessToken::new(token.access_token().secret());
anyhow::Ok(match token.expires_in() {
    Some(lifetime) => access_token.expires_in(lifetime),
    None => access_token,
})
```

`AccessToken` comes from `anthropic::credentials`. In the `None` arm it is returned with no lifetime set.